**Worked example: a product launch in OpenArt**

Suppose a marketing team is about to release a new running shoe and wants a launch video, followed by versions for other markets. Advertising and marketing teams are one of the audiences that OpenArt, an AI video agent platform, is built for, alongside film and TV studios and social media creators. The steps below follow what OpenArt's Claude Marketplace listing says the platform does.

*Inputs.* The team writes a brief and gathers the assets it already has, such as its logo and photos of the shoe. The listing says that OpenArt's agents, powered by Claude, turn a brief and existing assets into finished video, images and audio, with leading creative models available in one place.

*The launch video.* For the main piece, the team uses Director mode, the OpenArt feature that carries a project from idea to final cut. Product launch videos are among the things it creates, as are ads, brand films, series and social content. The listing states that characters, products and brand details stay consistent, which here would apply to the shoe and to any character who wears it.

*The follow-up versions.* For quicker pieces, the team begins with one of OpenArt's ready-made presets. When a piece works, the team turns it into variants. OpenArt names four directions for these: new products, formats, audiences and languages. The shoe team might produce a version in a second language and later adapt the same idea for a different shoe.